# How the Compliance API layers its request budgets

The Compliance API on Claude Platform allows 600 requests per minute for each parent organization. That shared limit covers every `/v1/compliance/*` endpoint and every key under the parent, meaning Compliance Access Keys and the Admin API keys of linked organizations. A standalone Claude Console organization, which has no parent, holds the 600-request budget itself.

Several kinds of request are charged to a second limit on top of the shared one:

| Request | Counts against |
| --- | --- |
| Local session endpoints (sessions run on users' machines) | The shared limit only |
| Remote session endpoints (sessions run in the cloud) | The shared limit and a second request budget keyed to the parent organization |
| Remote session list with `order_by=updated_at` | Also a lower limit for that order, once the shared limit lets the request through |
| Security posture endpoint | The shared limit and a lower limit of its own, keyed to the parent organization |
| `DELETE /v1/compliance/apps/projects/{project_id}` on a project in the new projects experience | The shared limit and the parent organization's delete budget |
| `DELETE /v1/compliance/apps/chats/files/{claude_file_id}` on a file of such a project | The shared limit and the same delete budget |

The order of the checks affects the accounting. A Security posture request that passes the shared limit is then counted against the endpoint's own limit. If the endpoint's limit refuses it, one request of the shared limit has already been spent.

Authentication comes before all rate limiting. A request with a missing key, an unrecognized key, or a Claude API key in place of a Compliance Access Key or Admin API key is rejected without consuming quota. A valid key without the required scope costs one quota unit before its 403 comes back. Security posture is the exception, because it checks scope ahead of the rate limit and its scope 403 is free.